**A 30-day cost spreadsheet from the Usage & Cost Admin API**

For a CSV of recent Claude API costs, take a window that closes at today's midnight UTC and opens a chosen number of days before it, 30 unless `days_back` says otherwise. Each cost entry becomes a row with date, workspace_id, description, currency ("USD" if the field is missing) and amount_usd. The Claude Cookbook implements this in Python as `export_costs_to_csv`, built on Anthropic's Usage & Cost Admin API. Its row comes from a `cost_report` entry `result`, the bucket's `date` and a numeric `amount`:

```python
row = {
    "date": date,
    "workspace_id": result.get("workspace_id", ""),
    "description": result.get("description", ""),
    "currency": result.get("currency", "USD"),
    "amount_usd": amount / 100,
}
```